**Where do the project and workspace go when I list agent versions on Google Cloud?**

*We use Claude on Google Cloud (Anthropic managed). I can't work out whether the workspace is a header or part of the address.*

Both the project and the workspace ID are part of the URL path for List Agent Versions (beta, Managed Agents) on Google Cloud (Anthropic managed). The host is `claude.googleapis.com`, the location segment is `global`, and `/v1/agents/$AGENT_ID/versions` follows `/invoke`. Authenticate with a bearer token printed by `gcloud`:

```bash
curl https://claude.googleapis.com/v1/projects/$ANTHROPIC_GOOGLE_CLOUD_PROJECT/locations/global/workspaces/$ANTHROPIC_GOOGLE_CLOUD_WORKSPACE_ID/invoke/v1/agents/$AGENT_ID/versions \
    -H 'anthropic-version: 2026-10-21' \
    -H 'anthropic-beta: managed-agents-2026-04-01' \
    -H "Authorization: Bearer $(gcloud auth application-default print-access-token)"
```

This request sends no `anthropic-workspace-id` header.